A cancel request for an MCP Task goes from Anthropic's server to the MCP server in two cases in Claude Managed Agents (beta). The first is when Anthropic's server ends the script, such as at an interrupt. The second is when the task asks for input, which a session can't give. An MCP Task is a long-running MCP call in a session with async tools. Either way the call closes with an error result, and the work might still complete on the MCP server.